**Q: What criteria did SK Telecom use to pick Claude over other models, and which one mattered most?**

After evaluating multiple large language models, SK Telecom (SKT) selected Claude on three requirements, according to Anthropic's case study. They were brand safety, natural communication abilities, and the performance achieved through the Amazon Bedrock integration.

Brand safety came first. Eric Davis, Head of AI Tech Collaboration Group at SKT, said, "For us, brand safety is crucial—anything that tarnishes the brand is just a no-go. Anthropic's huge focus on safety really stood out." Natural communication came second, since cultural nuance and empathy are essential in Korean customer service. The Bedrock integration was the final breakthrough, where throughput and latency had to meet SKT's standards.